More than 80 callback methods have to be implemented by any Windows app that receives events from the Zoom Video SDK, according to the Zoom plugin's "SDK Architecture Pattern" guide. Callbacks the app has no use for still need an override, and an empty one is enough:

```cpp
void onError(ZoomVideoSDKErrors errorCode, int detailErrorCode) override {}
```

These methods belong to the SDK's observer-pattern interface for events, which the app subclasses: `IZoomVideoSDKDelegate`.